**`--admin` compared with `--scope "org:admin"` in `ant auth login`**

The `org:admin` scope lets a short-lived token manage a Claude Console organization. A person at a terminal can request it from the `ant` CLI with either of two options.

```bash
# Standard form
ant auth login --profile admin --admin

# Fallback form
ant auth login --profile admin --scope "org:admin"
```

**The standard form** keeps the scopes that a sign-in already requests and adds `org:admin` to them. It signs in under its own profile, `admin`, and makes that profile the active one. Other open shells pick up the change, so until you switch back, any client in them that relies on the active profile, such as the `ant` CLI, can run with admin rights.

**The fallback form** answers a specific failure. When the standard form stops with `This organization doesn't allow signing in without an API key`, rerun the commands with `--scope "org:admin"`. The trade-off is that the resulting token manages the organization and can't call Claude.

Remember which form you used, because renewal depends on it. The token is exported like this:

```bash
export ANTHROPIC_AUTH_TOKEN=$(ant auth print-credentials \
  --profile admin --access-token)
```

If requests keep returning 401 even after you rerun that `export`, sign in again with the identical `ant auth login` command, then export once more. Someone who needed the fallback form repeats the fallback form.

An automated job whose platform has an identity provider takes a different route. It receives `org:admin` through Workload Identity Federation (WIF), by way of a federation rule that an admin creates to grant the scope.